An analyst at a museum, Odile, already has a plain Python helper, `def count_visitors(gallery, day)`, and wants her agent to call it. She plans to put a decorator on top and leave the signature alone.

In Anthropic's agent-sdk-workshop, a function decorated with the Agent SDK's `@tool` has two signature rules. It must be defined with `async def`, and it must take a single `dict` argument, because the SDK passes tool inputs that way. Odile's two parameters therefore become keys that she reads from the dict:

```python
@tool(
    "count_visitors",
    "Count visitors to a gallery on a given day.",
    {"gallery": str, "day": str},
)
async def count_visitors(args: dict) -> dict:
    gallery = args.get("gallery", "")
    day = args.get("day", "")
    return _text_result(f"[MOCK] Visitor count for {gallery} on {day}")
```

`_text_result` is the workshop's helper for building the required return value.